**The `plugin_ids` body parameter**

`plugin_ids` is the body parameter of Update Bundle Plugins, the beta Claude API method for setting the Plugins of a Claude Tag Bundle. It is optional and accepts an array of strings or null. An array replaces the Bundle's whole Plugin list. Null clears the list, and so does an empty array. When the request leaves `plugin_ids` out, nothing changes.

```json
{
  "plugin_ids": [
    "plugin_01JyHfbRkZvD1gW7oTqXc3Ne"
  ]
}
```

After this body is sent, the Bundle holds exactly that one Plugin.